A finance partner for an engineering department is asked whether spending on AI help for programmers pays back, and he wants figures in both money and time. Anthropic's case study on Bito supplies one of each. According to the case study, teams using Bito's Claude-powered tools reported a "$14 return per $1 spent on AI developer tooling." The same teams recovered "1 full work day per sprint," time that had previously been lost to tedious review processes. A sprint is one of the fixed work periods that a software team plans around. Both numbers are what teams reported, as relayed in Anthropic's case study, and the finance partner labels them that way in his budget memo: $14 back per $1 spent, and one work day regained each sprint.